Picking the tool calls out of a Claude response in Go means finding which content blocks are `anthropic.ToolUseBlock` values. Each element of `resp.Content` arrives as a `ContentBlockUnion`, a flattened struct rather than the specific variant. The Claude Go SDK supplies a method that returns the variant, which a type switch can then match against `anthropic.TextBlock` or `anthropic.ToolUseBlock`. That method is `AsAny()`.

```go
for _, block := range resp.Content {
    switch variant := block.AsAny().(type) {
    case anthropic.TextBlock:
        fmt.Println(variant.Text)
    case anthropic.ToolUseBlock:
        fmt.Println(variant.JSON.Input.Raw())
    }
}
```